**How keystrokes become commands**

Typed text stops being mere text once a terminal, run dialog or launcher holds keyboard focus, because it then gets run. A click can likewise start a program. For that reason a desktop given to Claude should leave these out whenever the task allows. Where the work depends on one, limit how far a command can reach by isolating the desktop, and ask a person ahead of both clicks and keyboard input. The keyboard tools concerned are `type`, `key` and `hold_key` in the computer toolset of the Claude Python and TypeScript SDKs, which is in beta.